Two engineers share a config file for a marathon-training planner on Claude Opus 5. One switched reasoning off months ago. The other has just pushed the premium tier to the model's `max` setting, and now every premium request fails with a 400 while the free tier keeps working.

The two settings conflict on the Claude API. Claude Opus 5 accepts `"thinking": {"type": "disabled"}` only when `output_config.effort` is `high` or lower. Disabled thinking paired with `xhigh` or `max` returns a 400.

One fix keeps thinking off and lowers the effort:

```json
"thinking": {"type": "disabled"},
"output_config": {"effort": "high"}
```

The other keeps `max` and removes the `thinking` field, which on Claude Opus 5 runs adaptive thinking. The first fix won't survive a move to Claude Opus 5.5, Claude Opus 5.6 or Claude Sonnet 5.6, which reject `disabled` at every effort.